# Worked Example: A Claims Document Moves Through DXC's Assure

Assure, DXC Technology's orchestration platform for insurance, has four layers: document intelligence, workflow orchestration, smart apps (agents built for single jobs) and compliance. This example follows one claims document through the platform as Anthropic's customer case study describes it. The case study names no Claude model version.

**Step 1: reading.** The document lands in the document intelligence layer, and Claude classifies its type in under a second. It then extracts the policy, the party, the amount and the date, and flags what a human needs to do. Had the document been an underwriting submission, the same layer would have read it, structured the risk and framed it for the underwriter on an exception basis.

**Step 2: choosing a model tier.** Simple triage runs on lighter tiers. If the file is a hundred-page claim, it's routed to a frontier model.

**Step 3: reaching a person.** Workflow orchestration moves the decision to the right people. The Claude-powered agents stay inside set authority levels, and humans own the checkpoints on calls that carry material, legal or financial weight. DXC executive Bill Pieroni said Claude "does a better job at flagging uncertainty and asks when there's uncertainty rather than guessing," which he called the behavior regulated work like insurance demands.

**Step 4: the record.** The compliance layer is built for an industry that spans more than 200 countries and territories. "Every action is recorded: who decided, what basis, what moment, whether it's a person or the agent," Pieroni said. With that record, a regulator can reconstruct the decision end to end.